Getting another model's strategic view without ending the current turn is possible in Claude Managed Agents (beta). Picture a coding agent that has written a feature and wants the work reviewed before it finishes, or one that is blocked on a problem, or one still deciding how to begin. In each case the session's primary thread can consult a separately configured model and then carry on with the same turn. Managed Agents calls this consulted model the advisor.